**What to expect at the end of the mode cycle**

Heading for auto mode by keyboard in the Claude Code CLI takes you through `bypassPermissions` first if both modes are enabled, because those two come last, with `auto` after it. Arriving at `auto` asks for no confirmation, and it shows up only when auto mode is available. No number of presses reaches `dontAsk`, the mode that denies anything that would prompt; it takes `claude --permission-mode dontAsk`. All of this describes the `Shift+Tab` cycle.